**Q: I ported a Python Claude Agent SDK script to TypeScript, kept the same `env` option with one variable in it, and now `PATH` is gone from the subprocess. Why?**

The two SDKs treat `env` differently. Python merges the option into the inherited environment, so passing a single variable keeps everything else. TypeScript replaces the subprocess environment with whatever you pass, which drops variables such as `PATH` unless you include them.

Spread `process.env` into the option first, then add your own values:

```typescript
env: {
  ...process.env,
  CLAUDE_CODE_MAX_CONCURRENT_SUBAGENTS: "5",
},
```

The Python form, `env={"CLAUDE_CODE_MAX_CONCURRENT_SUBAGENTS": "5"}`, needs no such step. This describes TypeScript SDK v0.3.219 and Python SDK v0.2.127 and later.